An engineer inherits the infrastructure of a news-digest app and finds a folder where an earlier Anthropic storage file was once applied. Dropping the newest file on top and running an upgrade looks like routine housekeeping.

It's unsafe here. The Terraform setup file for an Enterprise Frontier Safeguards (EFS) customer-held bucket on Claude Platform must not be applied in a directory where an older file was applied. Current role names carry a 20-character digest made from the organization ID, user profile ID and bucket name. If the role names in the existing Terraform outputs have no such digest, like `anthropic-efs-ingest`, the apply would delete those roles, and Anthropic would lose access to that bucket.

On seeing names of that older form, the engineer leaves the roles untouched and contacts Anthropic.